**We have branch protection on `main`. That guarantees a Claude Code cloud session can't push there, correct?**

Only if the GitHub access you connected can't bypass the rule. In Anthropic-hosted Claude Code cloud sessions, GitHub decides which branches a session can update, by applying your repository's branch protection rules and rulesets to the connected GitHub access. A rule that this access is allowed to bypass doesn't block the session's push, so check what bypass rights that access has.

Separately, the GitHub proxy that carries the session's GitHub traffic enforces two restrictions of its own. It rejects branch deletions, and it rejects pushes of anything other than a branch, such as a tag. Which branches can be updated is left to GitHub's rules.